Twenty Claude models can have their tool calls executed automatically by an Anthropic SDK. The set includes `claude-haiku-4-5-20251001`, `claude-haiku-5-5`, `claude-sonnet-4-6`, `claude-sonnet-5`, `claude-sonnet-5-5`, and `claude-sonnet-5-6`. It also contains `claude-opus-4-5-20251101`, `claude-opus-4-6`, `claude-opus-4-7`, `claude-opus-4-8`, `claude-opus-5`, `claude-opus-5-5`, and `claude-opus-5-6`. The remaining seven are `claude-mythos-preview`, `claude-mythos-5`, `claude-mythos-5-1`, `claude-mythos-5-2`, `claude-fable-5`, `claude-fable-5-1`, and `claude-fable-5-2`. These are the supported models for the SDK tool runner, which is in beta.